**What `null` means for one setting inside `multiagent`**

`null` on an individual setting in the `multiagent` block means "reset to the default", which is not the same as "turn off". The block is the delegation configuration of an agent in Claude Managed Agents (beta). `workflows` shows the difference: its default is on, so an update that sets it to `null` enables dynamic workflows. The Python SDK writes null as `None`; here `client` is the SDK client and `agent` an existing agent:

```python
client.beta.agents.update(
    agent.id,
    multiagent={"type": "multiagent_20261001", "workflows": None},
)
```